A research assistant that must cite the pages it reads, or that may fetch no more than five URLs, depends on settings that only one of two Claude Platform products provides for web fetching. In the Messages API, the fetch cap is `max_uses` and citing is controlled by `citations`; both sit on the `web_fetch` entry in the request's `tools`. An agent built on Managed Agents has access to neither setting, and `cache_control` is also unavailable for web fetch in that product, even though the tool itself is part of the agent toolset.